**Q: I've run prompt-cached agents before, so I suspect `approval_surface` in the commerce-agents merchant agent is something you fix per deployment and don't change per request. True?**

True, and the same holds for `require_host_approval`, the setting that makes `apply_change` depend on an approval recorded by host code. In the reference merchant agent of anthropics/commerce-agents, both values render into the static prompt and into refusals. For that reason they are set per deployment, and a change to either one is a redeploy. When you fill in `approval_surface`, name the real surface where your operators approve changes, since that value appears in the prompt and in the refusals.